Repeated searches can occur in a Claude application that discovers tools on demand, because some tools are needed far more often than others. To cut down on searching for the same tools again, the application can cache the definitions that are used frequently. This step appears as "Implement caching" among the suggested next steps of the Claude Cookbook recipe "Tool search with embeddings" (November 24, 2025).